A SQL statement can be well formed, execute cleanly and still answer the question incorrectly, as the Claude Cookbook's Text to SQL guide (September 23, 2024) warns. Such a query triggers no retry in the guide's Python notebook, because success there means only that no exception was raised. Execution errors alone send the query back to Claude for correction. This limit applies to the guide's self-improvement loop, whose failure path is the `except` branch of `execute_sql_with_feedback`:

```python
except Exception as e:
    return False, None, str(e)
```